A logistics startup has a route-planning assistant whose prompts end with "work it out step by step first." The team added that line by hand and wants to know whether Claude Platform has a real switch for it.

That switch is thinking, which lets Claude reason through a problem before it answers and keeps the work apart from the answer. In the Messages API, thinking is on by default. On a model where it is off by default, a request turns it on by setting the `thinking` field, using a value that the model accepts.

This Python SDK call shows where the field goes, using adaptive thinking on Claude Opus 5.6:

```python
client = anthropic.Anthropic()

response = client.messages.create(
    model="claude-opus-5-6",
    max_tokens=16000,
    thinking={"type": "adaptive"},
    messages=[{"role": "user", "content": "Order these five stops for the shortest trip."}],
)
```

Before switching models, the team checks the new model's default.